`issued-invoices-import` is a Wflow plugin skill for Claude that brings issued invoices, meaning outgoing ones, into wflow.com. It is meant for invoices that were created in another system, such as an invoicing tool, an e-shop, an ERP or a hand-kept Excel file. The skill reads from any xls, xlsx or csv file and performs the import through the wflow MCP.